`tool_use_input_max_bytes` and `tool_result_max_bytes` are the truncation parameters of the two session transcript endpoints in the Claude Platform Compliance API:

```text
GET /v1/compliance/apps/sessions/local/{session_id}/messages
GET /v1/compliance/apps/sessions/remote/{session_id}/messages
```

Each parameter accepts either a positive byte count or `-1`, which stands for the server maximum. A value outside those choices, such as `0`, fails validation with a 400 `invalid_request_error`. Local sessions run on users' machines, and remote sessions run in the cloud.